Nadia maintains her company's LLM gateway. Developers will soon log in from Claude Code with their work accounts, and she realizes the same identity provider also issues tokens for the expense tool and the wiki. She doesn't want one of those tokens to open the gateway.

Claude Code's company-account sign-in (v2.1.347 or later) depends on the gateway validating what it receives. For every token from the identity provider, the gateway should check four things: signature, issuer, expiry, and audience, which is the `aud` claim.

The audience check is what excludes tokens issued for other applications. Nadia limits the accepted values by token type:

* For ID tokens, which Claude Code sends unless configured otherwise, she accepts Claude Code's client ID, or Claude Desktop's if the gateway serves both apps.
* For access tokens, if she switches to them, she accepts only the audience assigned to the gateway.